Running Claude Managed Agents with a self-hosted sandbox became supported from Go on 2026-05-19, when `anthropic-sdk-go` 1.44.0 shipped the feature with sandbox helpers. Deployments and credentials of the environment variable kind came afterward, on 2026-06-09, in 1.50.0. Vault validation, webhooks, outcomes and multiagents were already in place by then, having arrived on 2026-05-06 in release 1.41.0 of the Anthropic Go SDK.